An administrator wrapped the line that lets employees' plugins back into an event inside an `if`, and asks whether that narrows the exposure. Under Claude Code's sec-default mod it does not. An organization's plugin seated above sec-default in `prepend` reopens an event with `next.to(e, "user")`, and the reopen is as wide as the hooks that spell that call, judged by pattern. The host reads their matcher and door over the dispatch as raised and never checks a condition inside the hook. A mod that shares the hooks worker can therefore cause the reopen there whether or not the branch was taken.

Two edge cases keep the guard. If a member above rewrites the argument into such a matcher, the call fails in the opener's hook, and the hop and its rewrite go on with the guard in place. A RegExp is not read past 65,536 characters, and the reopen is refused there.